**`setup init` and the two triggers for a new CA**

`setup init` provisions credentials for an MCP tunnel on Claude Platform (research preview) and keeps them in `data/`. It generates and registers a fresh CA in exactly two situations: `data/` is empty, or `TUNNEL_ID` has changed. Either one brings the cap of two active certificates into play, so revoke a certificate in the Claude Console beforehand if both slots are taken. Every other re-run picks up the stored tunnel ID and CA, and no second tunnel is created.